**Q: New to thinking features here. In Ruby, when did it become possible to clear thinking out of the context, and is the display setting from the same release?**

These were two changes in the Anthropic Ruby SDK, about four and a half months apart. Version 1.13.0, released on 2025-10-29, added the ability to clear thinking in context management. Version 1.24.0, released on 2026-03-16, made the thinking display setting generally available (GA). The first change belongs to context management, and the second concerns the display setting for thinking. Use 1.13.0 or later for clearing thinking, and use 1.24.0 or later for the generally available thinking display setting.